**Q: Which Era Context tools in Claude deal with plans and upgrading?**

Era Context, the personal finance plugin listed in the Claude marketplace, puts these under the `billing` name prefix. There are three billing tools among the 24 that the plugin lists:

- `billing__get_current_plan`
- `billing__list_plans`
- `billing__upgrade`

By their names, the first refers to getting the current plan, the second to listing plans, and the third to upgrading. The tool for recurring charges is outside this group: it is `transactions__list_recurring_charges`, under the `transactions` prefix.